Listing a Bundle's credentials with the Claude Tag API can return an `aws_sigv4` or `oauth2_authorization_code` credential that your code can't update or delete. The cause is that this API, a beta for Claude Enterprise organizations only, treats types that it can't add as read-only. Whenever `auth.type` is something other than `oauth2_jwt_bearer`, `gcp_service_account_key`, `basic` or `bearer`, the credential comes back with `read_only` set to `true`.